**I'm building a sync job that pushes our help articles into a Zoom Virtual Agent knowledge base. Which classic Zoom OAuth scope do I need so it can create and edit articles?**

The scope you want is `zva:write:km_kbs`. The classic OAuth scopes reference in the Zoom plugin (`partner-built/zoom-plugin` in Anthropic's knowledge-work-plugins repository) lists it under ZoomVirtualAgent with the description "View and manage your knowledge bases and articles". Four APIs are associated with it: Create sync request, Create article, Update article and Delete article. The retrieval calls Get article, Get articles and Get sync are listed under a separate scope, `zva:read:km_kbs`, described as "View your knowledge bases and articles".